A person who attests to a security control on the Security posture page in claude.ai may be shown a question as part of the process. If their written reply is saved along with the attestation, that text has a specific name in Anthropic's storage rules: it is the attestation's comment. It is distinct from the fields, which cover details such as the control and the attested value.